**A Beta badge or a missing Connect tokens section on a tunnel page**

If an MCP tunnel's page in claude.ai lacks a **Connect tokens** section, or displays **Beta token** or a **Beta** badge, the ordinary Claude Enterprise steps for rolling out edited values or config files are not the place to begin. Any one of these signs marks a research preview tunnel, and "Upgrading from research preview" is the guidance to read ahead of those steps.